At a biotech startup on Claude's Team plan, chemist Sofia asks Claude Science for a small set of molecules. She is working on a computer and the file is tiny, yet it opens as text rather than as drawings she can compare.

On Team and Enterprise plans, an organization setting is worth checking. When a Claude Science result opens as text there, the user asks an Owner of the organization to check that **Artifacts** is on. The setting is in **Organization settings > Artifacts**, at https://claude.ai/admin-settings/artifacts.

Sofia sends that link to her company's Owner and asks whether **Artifacts** is turned on. She had already ruled out two other causes of text results: viewing on a phone or tablet, and a file over 10 MB.